**Verifying that each device uses preinstalled SSH host programs**

A device whose policy Claude Desktop fails to read may go on uploading the remote server and Claude Code into home directories on SSH hosts, as though `sshHostProgramsPreinstalled` had never been set. Success on the pilot device therefore isn't enough, and every device needs its own check. After the user quits Claude Desktop, opens it again and connects to a host, the line `two programs preinstalled on SSH hosts` should be present in the device's logs directory, in `ssh.log`.